**Plan halts after I changed a workspace's resource type**

*This is my block for the Anthropic Terraform provider, and the plan stops with `Unable to Move Resource State`. Typo somewhere?*

```hcl
moved {
  from = anthropic_workspace.research
  to   = anthropic_beta_workspace.research
}
```

The spelling is fine. The problem is that `from` and `to` name two different resource types. A `moved` block changes a resource's address, but it can't change its type, and that error is how the plan stops when you try.

Take the block out. To change a workspace from `anthropic_workspace` to `anthropic_beta_workspace`, follow the steps on the `anthropic_beta_workspace` reference page in the Terraform Registry: https://registry.terraform.io/providers/anthropics/anthropic/latest/docs/resources/beta_workspace